**Which CloudTrail region shows Anthropic's access to my S3 bucket?**

*Our Enterprise Frontier Safeguards bucket isn't in `us-east-2`, so I've been reading AWS CloudTrail in the bucket's own region to see who reaches it. Is that the right place?*

Switch regions. To check who reaches an Amazon S3 bucket that you use with Enterprise Frontier Safeguards (EFS, in beta on Claude Platform), open **Event history** in AWS CloudTrail in `us-east-2`. That region is the one to use even when the bucket lives somewhere else.

Once there, review the `AssumeRole` calls into the IAM roles that your setup created. Each should come from the Anthropic AWS account that your setup file named, and any other caller is a reason to contact your Anthropic account team.